Five interviews is the interval at which a founder is told to pause and weigh the evidence on a startup hypothesis. At each pause, Claude Cowork turns the interview notes into one list of supporting evidence and another of challenging evidence. A significantly longer supporting list triggers a further question to Claude: does the imbalance come from the data itself, or from what the founder hoped to find? The two-list exercise belongs to the Idea stage chapter of Anthropic's Founder's Playbook.